Some portfolio systems let a connected tool find a household or an account, check its current value and run a report, yet never return structured holdings. Anthropic's plugin for financial advisors has a dedicated set of instructions for working with systems of that kind. Those instructions sit in the GitHub repository anthropics/claude-for-financial-advisors, home of the Claude for Financial Advisors plugin, in the file `partials/rules/report-only-systems.md`.